**Q: How do I set up the CockroachDB plugin for Claude Code and point it at my database?**

Setup takes two steps. First, install the CockroachDB plugin with this command:

```
claude plugin install cockroachdb
```

Then set the five connection environment variables:

```
COCKROACHDB_HOST
COCKROACHDB_PORT
COCKROACHDB_USER
COCKROACHDB_PASSWORD
COCKROACHDB_DATABASE
```

As their names indicate, they hold the host, port, user, password and database for your connection. After that you can start prompting. One first prompt suggested in the plugin's marketplace listing is "List all tables in my database and describe their schemas".